During a database migration, a language-school scheduling platform finds it needs a fresh Claude API identity record for one school it already serves with zero data retention (ZDR). The plan is to create the record, start using it immediately, and sort out eligibility later.

That record is a user profile, whose `uprof_` ID is sent on each request for the end customer. An end customer's user profile shouldn't change. When replacement is necessary, two rules apply. Don't change it more than once in any 30-day period, and mark the new profile as ZDR-eligible before sending its ID.

So the plan's order must be reversed. First update the new profile with `POST /v1/user_profiles/{id}`, setting `efs_edc_20261119` in `policy_attestations` and sending the `platform-efs-attestation-2026-11-05` beta. Only then switch the school's requests to the new ID.